**Design note: a job monitor for outcome-oriented Managed Agents sessions**

This Python service queues graded jobs on Claude Managed Agents (beta). Each job is an outcome: a description of the finished result plus a rubric that a grader applies after each iteration.

**Status source.** Two options exist. The service can listen on the session event stream for `span.outcome_evaluation_end`, or it can poll `GET /v1/sessions/{session_id}`, which in Python is `client.beta.sessions.retrieve(session.id)`, and read `outcome_evaluations[].result`. The dashboard summary uses polling and labels `pending`, `running` and `evaluating` as "in progress", since those values appear until an evaluation completes.

**Live view.** The detail page subscribes to the stream and draws two lanes. One lane holds `agent.*` events, including messages and tool use, which show the agent's progress. The other holds `span.outcome_evaluation_*` events, which show loop counts and grader feedback. That second lane is hidden for sessions without an outcome, as only outcome-oriented sessions emit those events.

**Operator input.** A text box sends `user.message` events to steer the work. No job blocks on it, because the agent keeps iterating unaided until it either succeeds or has no iterations left.

**Queueing.** A session supports a single outcome at once. When two jobs share a session, the queue withholds the second `user.define_outcome` until the terminal `span.outcome_evaluation_end` of the first has arrived.

**File lookup.** Deliverables are located by filtering the Files API list on `scope_id`, set to the session ID. That filter works only with the `managed-agents-2026-04-01` beta header on the list request, so the service calls the `beta` namespace and supplies the header itself:

```python
files = client.beta.files.list(scope_id=session.id, betas=["managed-agents-2026-04-01"])
```